The verification agents in the Agent SDK Dev plugin are the components that review a Claude Agent SDK application. The plugin's Claude marketplace listing names seven things they check: SDK installation, environment setup, correct usage patterns, type safety, import structures, error handling and documentation. The plugin supports both TypeScript and Python, and in this list the type safety check is marked as applying to TypeScript.